**Answering a `wait` call (async tools, Claude Messages API)**

The answer to a `wait` call is an ordinary `tool_result` block in the next `user` message. It can't be a running result, so `status: "running"` isn't allowed on it. Late results, which are later `tool_result` blocks for calls first answered as running, go in the same message.

```json
{
  "role": "user",
  "content": [
    { "type": "tool_result", "tool_use_id": "toolu_02", "content": "A result arrived." },
    { "type": "tool_result", "tool_use_id": "toolu_01", "content": "1 test failed." }
  ]
}
```